Who defines severity levels, commands an incident and updates stakeholders once Claude joins an on-call channel? In Anthropic's On-Call Kit, all three stay with the incident-management process the team already has. Running an incident is off limits for Claude, and so is communicating with stakeholders outside the channel where the on-call runs. The kit is meant to plug into the existing process, not to take its place. These limits are written in ONCALL.md, the standing on-call policy template in the GitHub repository anthropics/oncall-kit.